**Opening every local socket at once**

Elena runs integration tests on a throwaway Linux machine, where her agent's confined commands have to talk to several local services through socket files and to a virtual machine. She tried listing socket paths one by one, but that per-path list, `allowUnixSockets`, is macOS only.

The broader switch in the TypeScript Agent SDK is `allowAllUnixSockets`, a boolean in `SandboxNetworkConfig`. It defaults to `false`. Setting it to `true` allows access to all Unix sockets, and on Linux also to VM sockets (`AF_VSOCK`). It goes under `network` in the `sandbox` option of `query()`:

```typescript
sandbox: {
  enabled: true,
  network: { allowAllUnixSockets: true }
}
```

Unix sockets can lead to system services that reach outside the sandbox. Access to `/var/run/docker.sock`, for instance, effectively grants full host system access through the Docker API.